Linkly is a link-management and analytics platform. It has a connector listing in the Claude marketplace, where its stated function is to "Create and manage short links, track click analytics, and automate URL management." Once Linkly is added to Claude, those three kinds of work, handling short links, following their clicks and automating URL management, can be done from Claude.